**What a bash tool call looks like in a response**

A call to the Claude API bash tool (`bash_20250124`) arrives as a response with `stop_reason: "tool_use"`. Its content includes a `tool_use` block holding an `id`, the name `bash`, and an `input` with the shell command. Asked to list Python files, `claude-opus-5-6` can return this block:

```json
{
  "type": "tool_use",
  "id": "toolu_01A09q90qw90lq917835lq9",
  "name": "bash",
  "input": {
    "command": "ls *.py"
  }
}
```

The application runs `input.command` in its bash session and sends the output back as a `tool_result`.